Since the monitoring data now lands in their own cloud account, the makers of an online chess-tutoring app assume they can also supply the rules. They have a filter that catches students asking for engine moves during live games, and they are looking for a place to register it alongside the platform's checks.

There is none. Their workspace uses Enterprise Frontier Safeguards (EFS), a beta on Claude Platform in which Sealed Safety Data is written to customer-owned storage, and EFS doesn't accept customer classifiers. Traffic is checked by Anthropic's automated safety monitoring: automated systems that look for patterns of misuse across many requests. No person sees the content at that step.

What the team does own under EFS is the bucket and the review, since its own people review any findings. The cheating filter stays a separate part of the chess app and can't become part of Anthropic's monitoring.